**Q: Scrolling through inline comments is tedious. Is there one place listing everything Claude found on a PR?**

Open the pull request's **Checks** tab on GitHub and select **Claude Code Review**. Code Review, the managed service where Claude reviews pull requests, shows its findings there in a single table sorted by severity, with the columns Severity, File:Line and Issue:

| Severity | File:Line | Issue |
| - | - | - |
| 🔴 Important | `src/auth/session.ts:142` | Token refresh races with logout, leaving stale sessions active |
| 🟡 Nit | `src/auth/session.ts:88` | `parseExpiry` silently returns 0 on malformed input |

The table also includes any finding whose inline comment GitHub rejected, so it can list items you won't see among the comments.